**Timeline: how CLAUDE.md is written, corrected and retested**

In Anthropic's AI-native SDLC playbook (August 21, 2026), CLAUDE.md is configuration that steers the agent, and it changes over time.

**At setup.** The file gets a "Verifying your work" block. The playbook's example names `make build`, which must finish with "Build succeeded"; `make test`, which must be all green, with no failing test skipped or deleted; and `make lint`, with zero warnings. Claude is told to run all three before reporting any task complete, to paste the output, and to fix the code rather than the test when a test fails.

**The second time review flags a mistake.** The correction goes into CLAUDE.md as part of that review. Review also flags changes that make the file outdated.

**When a pull request touches the file.** The example workflow `.github/workflows/agent-evals.yml` fires on pull requests that touch `CLAUDE.md` or `.claude/**`. It installs Claude Code with `npm install -g @anthropic-ai/claude-code`, takes `ANTHROPIC_API_KEY` from secrets, and runs every eval (a prompt plus acceptance checks):

```bash
for eval in evals/*.json; do
  claude -p "$(jq -r '.prompt' $eval)" \
    --allowedTools "Read,Edit,Bash(make test)" \
    --output-format json > result.json
  ./evals/check.sh "$eval" result.json
done
```

**From the next PR onwards.** The recorded mistake is caught, because review reads CLAUDE.md.

**On schedule.** The same workflow also runs on cron `0 2 * * *`.

**Once a month.** The tech lead rates findings so the reviewer improves and caps the volume of Nits (minor findings) in REVIEW.md, the review policy file. Generated paths and whatever CI already enforces stay out of review.